**I'm drafting requests to our lawyers and accountants for the Anthropic application our vendor asked us to complete. What exactly goes in each email?**

For an application from a vendor's link, whether for zero data retention or Enterprise Frontier Safeguards (in beta), ask Legal for:

- The company's legal name and addresses
- The registration country, number, and date
- The majority owner, with any record of ownership

Ask Finance for at least one publicly available figure, together with where it comes from. Revenue, valuation, funding raised, or number of employees all qualify.

Send both emails early, since most of the answers in the application come from teams other than yours. Universities and public bodies can skip some of these items.